**Cloud sessions: how to start one**

A Claude Code cloud session runs on cloud infrastructure instead of your machine, and it can be started in five ways:

- claude.ai/code
- The Claude mobile app
- The Desktop app with **Cloud** selected
- The `claude --cloud` command
- A cloud scheduled task

```bash
claude --cloud
```